Metrics, logs, traces, continuous profiling and visualization each have their own product in one company's observability stack. Mimir covers metrics, Loki covers logs, Tempo handles traces, Pyroscope does continuous profiling, and Grafana provides visualization. The company behind all five is Grafana Labs, an Anthropic customer whose work on data visualization dates from 2014.